A solo developer of a board-meeting minutes assistant wants to know why the Claude API prompt cache keeps missing, but has no appetite for building a store of request bodies and a diff tool. Cache diagnostics performs that comparison server-side, with no payload logging, on the platforms that have it.

It is opt-in, and the `diagnostics` object belongs on every request. The first request has nothing to compare against:

```json
"diagnostics": {"previous_message_id": null}
```

Each later request passes the `id` of the previous response:

```json
"diagnostics": {"previous_message_id": "<id of the previous response>"}
```

On later turns, `diagnostics.cache_miss_reason.type` names where the two requests diverged. Skipping the object on one request typically makes the next one report `previous_message_not_found`, which means no comparison was made. Where the platform lacks the feature, log and diff consecutive payloads instead.